Spring brings a flood of quote requests to a landscaping company, whose agent drafts estimates every evening under a spending cap. The developer would like to drop the cap for the rush and restore it in June, but fears that removing it is permanent.

For a scheduled deployment in Claude Managed Agents (beta header `managed-agents-2026-04-01`), it isn't. The deployment, which starts a session on each cron firing, has `budget` update rules that differ from a session's. `budget` is accepted on create and on update, and sending this on update clears it:

```json
{"budget": null}
```

A cleared budget can be re-added later, so June's update simply sends the `budget` object again.

Each change applies from the next fired session. A session that is already running keeps the cap it was created with, and only that session's own update can change it.